**Thinking in a tool loop: what returns and where it shows up**

Thinking inside a tool loop follows its own rules on the Claude API. A tool loop is the repeated exchange in which Claude uses tools and the application replies to the API. One set of rules identifies the thinking-related blocks that the application sends back. Another describes where thinking appears as the loop proceeds. Loop code on Claude Platform has to respect both, returning the specified blocks and looking for thinking in the places where the rules put it.